Samir has installed the 10x Genomics extension in the Claude Desktop App and authenticated with his 10x Cloud Analysis account. Now he is staring at an empty message box, unsure how to phrase a request for a multiplexed single cell run, and he has started guessing at wordings in a notes file. The resource he needs is the 10x Genomics MCP Server Documentation. It contains sample prompts and prompting best practices for the integration, so he can model his requests on worked wording before asking Claude to configure and launch a Cell Ranger pipeline. When a labmate asks him how to get access, he points her to the same documentation, which gives more details on accessing the 10x Genomics integration for Claude.